Choosing a Ruby client for Claude on Amazon Bedrock starts with the endpoint. An application that calls the `InvokeModel` API on `bedrock-runtime` installs the `aws-sdk-bedrockruntime` gem and uses `Anthropic::BedrockClient`. One that targets `bedrock-mantle` installs the `aws-sdk-core` gem and uses `Anthropic::BedrockMantleClient`. Both classes come from the Anthropic Ruby SDK's support for Bedrock.